**Is "This conversation is too long to continue" a different error?**

*Some of our devices show `Your context window is full`, and others show `This conversation is too long to continue. Start a new session, or remove some tools to free up space.` Are these two separate problems with our LLM gateway?*

They are the same failure, worded differently by version. In Claude Desktop on third-party (3P), versions earlier than 2.37337 show the `This conversation is too long to continue` message in a task, where later versions show the `Your context window is full` card. In both cases automatic compaction failed: the session tried to shorten the conversation by summarizing it, and the summary request didn't succeed. Troubleshoot both by finding out in the gateway's logs why that summary request failed.